**Q: Does linking Claude API spans to our OpenTelemetry traces require Anthropic's Go SDK? We use a different HTTP client and don't plan to switch.**

It doesn't. When you call the Claude API from Go with raw HTTP or another client, you add the trace context to the request yourself. Inject the active span's trace context into the outgoing headers before sending:

```go
ctx, span := otel.Tracer("my-service").Start(ctx, "call_claude")
defer span.End()

propagation.TraceContext{}.Inject(ctx, propagation.HeaderCarrier(req.Header))
```

`ctx` must hold the active span, and `req` is your HTTP request to the Claude API. `propagation.HeaderCarrier` wraps the request headers so that `Inject` can write into them, which connects the API spans to your trace. Both `TraceContext` and `HeaderCarrier` come from `go.opentelemetry.io/otel/propagation`.